`read:compliance_user_data` is one of the key scopes that decide whether the Compliance API's Security posture response fills in `attested_by`, the object identifying who attested to a control. It works only in combination with `read:compliance_org_data`; a key holding `read:compliance_user_data` alone gets a 403 from the endpoint. The alternative is `read:org_audit`, which is enough by itself. For a key with `read:compliance_org_data` and neither of the other two scopes, the request is allowed but `attested_by` is `null`.